A fantasy game lights up a spell icon as soon as its Claude-driven opponent begins an action. The developer assumed the signal would come well ahead of the spell's details, but on some turns the icon and the full details land almost together.

The game streams from the Claude API using `claude-opus-5-6` and strict tool use, where `strict: true` holds the `cast_spell` input to its JSON Schema. For a streamed strict call, the `tool_use` block, which carries the tool's `name` and `input`, starts when its first input is ready. That input may come one parameter at a time or all at once when the call ends, so the block's start is not a dependable early warning.

An animation that needs lead time should begin from some other trigger. The spell itself should resolve only when the stream ends with `message_stop` and stop reason `tool_use`.